**`tool_error` vs `error` in the MCP Inspector's per-call load output?**

*Seeing both. Same thing?*

They are different failures. When the MCP Inspector CLI runs with `--load --output <path>`, each NDJSON line carries an `outcome` with one of three values:

- `ok`: the call succeeded.
- `tool_error`: the tool ran and reported a failure, and `message` holds the result's text.
- `error`: the call threw, and `message` holds the thrown message, such as `Request timed out`.

A successful call and a thrown one look like this:

```json
{"seq":17,"worker":3,"startMs":412.5,"latencyMs":14.218,"outcome":"ok"}
{"seq":18,"worker":0,"startMs":415.02,"latencyMs":30001.4,"outcome":"error","message":"Request timed out"}
```

Filtering on `outcome` separates failures that your tool reported from calls that never produced a result.